**Q: New to this. Does the Lookout plugin have you line up new tools and plan a broad launch for version one?**

No, its listing points the other way on both counts. What If the Lookout Built This, a Claude marketplace plugin by Lex from SigmaStudioz, gives a review that covers the cheapest working version, built from what is already at hand rather than from new purchases. For the first release, the listing describes the first version shipped to one real person nearby. The starting point is a low-cost build that works, and the first audience is a single actual person close to the builder. You get this review by asking to have the Lookout take a look.